**Where do I add Asana in Claude Tag?**

*Token's ready. Where does it go?*

Open Organization settings > Claude Tag > Claude's connectors (https://claude.ai/admin-settings/claude-tag?access=connectors). Click **Add** and pick **Asana** from the choices. In the connect form, paste your Asana personal access token into "Claude's personal access token"; "Allowed websites" is already preset to `app.asana.com`. If the form offers the Asana plugin, keep that box selected. Clicking **Connect** saves the connector. One warning before that last click: the first credential you add for a service from this tab turns on in every workspace and channel the moment it's saved, so settle any narrower reach first.